**Q: `review_date` on a Security posture attestation is only a reminder to take another look, right? Nothing changes that day?**

Something does change. An attestation is a person's recorded statement, made on the Security posture page in claude.ai, about how the organization stands on a control. Its `review_date` is its end date, and when that date arrives the attestation is no longer in effect.

Security posture sets the end date 90 days after the save, unless the person chooses to save without one. An attestation can also end before that date: someone can clear or change it, and on an automatic or information-only control, a change in the current value ends it.